Claude Code (2.1.336 or later) may stop using an organization's connection on some computers, and may not start on them at all unless the developer or the computer sets a provider. This happens when two conditions meet: the computer doesn't accept the organization's commands, and the organization's JSON in the Enterprise Admin Console sets `hooks`, the setting that runs commands on the developer's computer.